**Q: Was Jared Sires doing anything with agents, or only single-purpose sales tools?**

As of Anthropic's June 5, 2026 article, he was moving further into agent work. Sires, product manager of Anthropic's go-to-market team, was experimenting with the Agent SDK and with chaining workflows, meaning that the output of one Claude run feeds the input of the next. The article presents this as experimentation. It followed his earlier tools: CLAFTS, a Gmail application that drafts customer replies, and the daily brief and daily recap skills, which he said together amount to Claude managing daily tasks, "which essentially becomes an agent."